A freelance developer has agreed to build an AI assistant for a client whose systems already run on Amazon's cloud. She works with Claude and would like help that goes beyond writing the first version, since she will also have to ship the assistant and keep it running afterward.

AWS Agents is a plugin aimed at that whole span of work. Its listing in the Claude plugin marketplace, at claude.com/marketplace/plugins/aws-agents, opens with the line "Build, deploy, and operate AI agents on AWS." The three verbs match her three jobs: creating the agent, putting it into service, and running it.

The plugin's skills cover scaffolding agents with Amazon Bedrock AgentCore, connecting tools, memory, policies, evaluation, debugging and production hardening. From the listing she can install the plugin or follow the link to view its source.